**Where do I define my bot's personality and what it's able to do in Claude Managed Agents? Ideally I'd save that once instead of resending it.**

Put it on an Agent, the object behind the `/v1/agents` endpoint. In Claude Managed Agents, an Agent defines both persona and capabilities, and it holds five kinds of configuration: the model, the system prompt, tools, MCP servers and skills. The object is persisted, so you create it and later refer to it by ID, and it is also versioned. A code-review bot, for example, would keep its reviewing instructions in the system prompt and its tool list on that same object. Create the Agent first: a session, which is the stateful interaction where the work happens, cannot be started until the agent exists.